**Porting notes: moving the Linked billing authorization request out of Python**

Suppose you are rewriting a Linked billing back end (Claude Platform OAuth, in beta) in another language. No Anthropic SDK covers `auth.claude.com`, so the pushed authorization request, which hands an approval's details to that host, stays a plain HTTP call. The Python version uses `httpx2`, which comes with the Anthropic SDK:

```python
digest = hashlib.sha256(code_verifier.encode()).digest()
assertion_file = Path(os.environ["CLIENT_ASSERTION_FILE"])

response = httpx2.post(
    "https://auth.claude.com/v1/oauth/par",
    json={
        "response_type": "code",
        "client_id": CLIENT_ID,
        "redirect_uri": "https://app.example.com/claude/billing/callback",
        "scope": "billing:attribution",
        "connection_type": "organization_shared",
        "connection_auth_target": "platform",
        "user_profile_id": user_profile_id,
        "state": state,
        "code_challenge": base64.urlsafe_b64encode(digest).rstrip(b"=").decode(),
        "code_challenge_method": "S256",
        "client_assertion_type": "urn:ietf:params:oauth:client-assertion-type:jwt-bearer",
        "client_assertion": assertion_file.read_text().strip(),
    },
    timeout=10,
)
if not response.is_success:
    raise RuntimeError(f"Request failed: {response.status_code} {response.text}")
```

Carry these points over:

- **Markers.** `connection_type` set to `organization_shared` and `connection_auth_target` set to `platform` identify the request as Linked billing. `user_profile_id` says which customer it concerns, and `redirect_uri` is the one registered for your app.
- **Challenge encoding.** The PKCE code verifier is a random secret held by your back end. Hash it with SHA-256, encode the raw digest as URL-safe base64, and strip the trailing `=` characters. Send the result as `code_challenge` with the method `S256`.
- **Client assertion.** This JWT accompanies the client ID. Copy the `client_assertion_type` URN exactly. The code reads the JWT from the file that `CLIENT_ASSERTION_FILE` names, and does so on each request, because the JWT rotates.
- **Failure and output.** Raise an error on an unsuccessful response. On success, build the approval URL from the response's `request_uri` and return it with `state` and `code_verifier`, which the caller stores.